A ski resort's engineers review every change through pull requests, except for their snow-report agent, whose settings sit inside a TypeScript setup script. They would like that agent treated like the rest of their configuration. For Claude Managed Agents, the recommended approach is to define agents and environments as version-controlled files and sync them with the `ant` CLI:

```bash
ant apply
```

Agents are persistent, so they are created once and referenced by ID afterwards. With the definitions in files, the CLI does the creating and updating, and the resort's application only passes the stored agent ID to `client.beta.sessions.create`.

In-code creation through `client.beta.agents.create` and `client.beta.environments.create` in the TypeScript SDK remains available. It is meant for cases where you must provision programmatically, and even then the create call belongs in setup, outside the request path.